Keeping the built-in tools available while leaving the two web tools off suits a Claude Managed Agents (beta) job that does not need the web. It takes a general setting and two named exceptions, both inside the `agent_toolset_20260401` entry of the agent's `tools`. The general setting is `default_config: { enabled: true, permission_policy: { type: "auto" } }`. The exceptions are `configs: [{ name: "web_fetch", enabled: false }, { name: "web_search", enabled: false }]`. In the TypeScript SDK the entry is passed to `client.beta.agents.create`, and developer-defined entries of `type: "custom"` can be listed next to it.